Flattening is the technique that can sometimes make an agent's tool loop eligible for Claude API batch processing. A tool loop is the cycle in which the model calls a tool, reads the result and continues. Batch requests are single-shot and cannot pause mid-batch for such calls. To flatten a loop, the application pre-fetches the inputs that the tools would have returned and places them in one request. No parameter does this: it is an architecture decision, and it changes how the model reasons about the task.